Yuki opens Claude for Desktop hoping to find the controls for external tools that a coworker showed her, and sees none of them. She suspects that her installation is incomplete.

Those controls belong to the Model Context Protocol (MCP), and Claude for Desktop shows its MCP interface elements only when at least one server is properly configured. With no valid server entry, they stay hidden. Servers are added under the `mcpServers` key of `claude_desktop_config.json`, the app's configuration file. An entry for a Ruby weather server on macOS or Linux looks like this:

```json
{
  "mcpServers": {
    "weather": {
      "command": "bundle",
      "args": ["exec", "ruby", "weather.rb"],
      "cwd": "/ABSOLUTE/PATH/TO/PARENT/FOLDER/weather"
    }
  }
}
```

Yuki replaces the placeholder with her project's absolute path, saves the file and restarts the app.